**Worked example: two bugs in a JavaScript file-reading agent**

An agent built on the Claude API gives Claude a tool that reads files, and it keeps a log of each tool input as serialized JSON text. Two separate bugs surface.

*Bug one: a path check stops matching.* The team moves to a newer Claude model, and this test on the logged text begins returning false:

```javascript
const isReport = serializedInput.includes('"reports/q1.txt"');
```

Claude model versions do not all escape forward slashes and Unicode characters the same way in tool inputs. In JSON, `reports/q1.txt` and `reports\/q1.txt` denote one value, yet they are different sequences of characters. The repair is to decode first and compare the decoded field:

```javascript
const input = JSON.parse(serializedInput);
const isReport = input.path === "reports/q1.txt";
```

Python code does the equivalent with `json.loads()`. Raw string matching against serialized input should never be used in either language.

*Bug two: a 400 after the tool runs.* The agent passes each assistant message through a routine that shortens long text before storing it, and that routine also touches thinking blocks. The request that carries the tool's output fails with status 400 and type `invalid_request_error`. Its message includes this text:

```
`thinking` or `redacted_thinking` blocks in the latest assistant message cannot be modified
```

That wording, seen when a conversation continues after a tool call, means the application changed Claude's thinking blocks before returning them. Here the shortening routine is responsible. The team changes the agent to resend the whole assistant message exactly as the API delivered it, and only then to append the `tool_result`, the block that reports the file's contents to Claude.